Eighty characters per chip and four chips at most are the limits on suggestion chips in anthropics/commerce-agents. The same cleaning step that enforces them also strips control and invisible characters, collapses whitespace, and discards chips that are empty. A `PresentSuggestionsPayload` left with no chips after this step fails. The function that performs the cleaning is `sanitize_suggestion_chips`, located in `commerce_common/fencing.py`.